Naming a transport or proxy type on `anthropic` Python SDK 1.x means importing it from `httpx2`, the fork of `httpx` underneath the SDK: `httpx2.BaseTransport` for sync transports, `httpx2.AsyncBaseTransport` for async ones, and `httpx2.Proxy` for a proxy. A proxy URL string also works. These stand in for four re-exports that 1.x removed: `anthropic.Transport`, `anthropic.ProxiesTypes`, and `AsyncTransport` and `ProxiesDict` from `anthropic._types`.

```python
from anthropic import Anthropic, DefaultHttpxClient

client = Anthropic(http_client=DefaultHttpxClient(proxy="http://proxy.example"))
```